Scan turnaround fell from 3–5 days to under an hour, and security testing coverage rose from roughly 10% to over 80% across 1,600 applications and 500,000+ APIs. Those numbers, published by Anthropic on May 21, 2026, were reported by Accenture from its own global IT infrastructure, where it first validated its work with Claude Opus at scale. They are the results behind what clients receive from Accenture's agentic platform, Cyber.AI.